**We still have a Claude Opus 4.5 service. A teammate says the interleaved thinking beta covers it on any platform, Amazon Bedrock included. True?**

Not on plain Amazon Bedrock, where the beta covers Claude Haiku 4.5 alone. Interleaved thinking is Claude's reasoning between tool calls. For Claude Opus 4.5 and Claude Haiku 4.5, it works only in the Messages API, with the deprecated extended thinking and the `interleaved-thinking-2025-05-14` beta header.

Both models are in the beta on the Claude API, Amazon Bedrock (bedrock-runtime), Claude Platform on AWS and Claude Models on Google Cloud (Anthropic managed). Your Claude Opus 4.5 service can therefore use it on any of those four. Managed Agents isn't an alternative for this feature, since neither model is listed there.